Literacy comes first and leadership support second among the obstacles to AI adoption across a workforce of 15,000. On the leadership side, adoption falls short if leaders are not discussing AI, using it themselves and showing in public that it amplifies people's work instead of taking jobs. This is the view of Eric Pace, Head of AI at Cox Communications, who told Anthropic that the value proposition would be very hard to sell to the rest of the company without president Mark Greatrex standing up to show support.